**Is a scheduled deployment tied to the Google Cloud access of whoever created it? I'd like to know whether it dies along with their permissions.**

It outlives them. On Claude Models on Google Cloud (Anthropic managed), a Claude Managed Agents scheduled deployment (beta) keeps running after its creator's Google Cloud access is revoked, so revocation is no way to shut the schedule down.

Stopping it takes an explicit action on the deployment itself. Pause it if the schedule may be wanted again; sessions that are already running will continue. Archive it if it is finished for good, since archive is terminal and blocks later modification. With the Python SDK, use one of these:

```python
client.beta.deployments.pause(deployment.id)
client.beta.deployments.archive(deployment.id)
```